**Verifying a Managed Agents webhook in Python**

*My endpoint receives Claude Managed Agents webhooks to wake a self-hosted sandbox worker. Do I just parse the JSON body myself and start working?*

Use the SDK's `client.beta.webhooks.unwrap` instead. It verifies the delivery and parses it into an event, using the signing key that the client reads from the `ANTHROPIC_WEBHOOK_SIGNING_KEY` environment variable. Pass it the decoded raw body and the request headers. Then look at `event.data.type` and ignore every event except `"session.status_run_started"`:

```python
async def handle(raw: bytes, headers: dict[str, str]) -> dict:
    event = client.beta.webhooks.unwrap(raw.decode(), headers=headers)
    if event.data.type != "session.status_run_started":
        return {"status": "ignored"}
    asyncio.create_task(drain())
    return {"status": "accepted"}
```

Here `client` is an `anthropic.AsyncAnthropic` instance, and `drain()` is your coroutine that empties the environment's work queue in the background.